Jitter on Claude Managed Agents scheduled deployments (beta) spreads load by shifting when a cron-triggered run really executes. Its size depends on the interval between runs: up to 15 percent of that interval, bounded by a 5-second minimum and a 9-minute maximum. A schedule that fires every ten minutes can therefore see up to 90 seconds of jitter, while a weekly schedule is held to the 9-minute cap.